`middleware` is a request option in the Anthropic PHP SDK that runs your code around every HTTP request a client sends. It accepts callables that take the request and `$next` (the closure that continues the chain), and instances of classes implementing `Anthropic\Middleware`.

```php
use Anthropic\Middleware;
use Psr\Http\Message\RequestInterface;
use Psr\Http\Message\ResponseInterface;

final class TracingMiddleware implements Middleware
{
    public function handle(RequestInterface $request, \Closure $next): ResponseInterface
    {
        return $next($request->withHeader('x-trace-id', bin2hex(random_bytes(8))));
    }
}

$client = new Client(requestOptions: ['middleware' => [new TracingMiddleware()]]);
```

The request and response types in `handle()` come from `Psr\Http\Message`.